`agent_toolset_20260401` is the built-in toolset type that a minimal Claude Managed Agents agent lists in `tools`. In this Python SDK example, the toolset's `default_config` enables it under the `auto` permission policy, in which a tool call can pause for approval, while `configs` disables `web_fetch` and `web_search`. The agent is named "Coding Assistant" and uses the model `claude-opus-5-6`.

```python
agent = client.beta.agents.create(
    name="Coding Assistant",
    model="claude-opus-5-6",
    tools=[
        {
            "type": "agent_toolset_20260401",
            "default_config": {"enabled": True, "permission_policy": {"type": "auto"}},
            "configs": [
                {"name": "web_fetch", "enabled": False},
                {"name": "web_search", "enabled": False},
            ],
        },
    ],
)
```